**Custom headers vanish from gateway requests**

The operator of a company's inference gateway notices that requests from Claude Desktop no longer carry the team's custom headers.

In a breaking change for third-party (3P) deployments, Claude Desktop v2.37337.1 (2026-10-13) removed three former key names. Each became an unrecognized key, with no effect and no deprecation notice.

| Removed | Use instead |
|---|---|
| `enduserAttribution` | `endUserAttribution` |
| `trustBootstrapLocalExec` | `trustBootstrapDelivery` |
| `inferenceGatewayHeaders` | `inferenceCustomHeaders` |

With the old names, no custom inference headers are sent. End-user attribution is on, except in the Windows registry, where names ignore case and `enduserAttribution` still reads as `endUserAttribution`. A `bootstrapUrl` set by device management (on Windows, machine policy only) is trusted without asking each user. The operator moves the headers to `inferenceCustomHeaders` and checks for the other two names.